The Agent SDK and Managed Agents are frameworks that set many latency levers for a Claude application running on them. A latency lever is a change that can shorten the wait users feel. On such a framework the application code controls only some levers, so a latency review should state which ones those are. The platform matters too, because the set of available levers differs from one platform to another.